**Brainlabs and Claude: still purely reactive, where someone has to ask first?**

Not entirely. Anthropic's case study of Brainlabs, a media agency, reported that the company was running Managed Agents inside Notion, set up to trigger Claude when work changes state. With those agents firing on state changes, the case study said, Brainlabs was seeing what proactive, not just reactive, automation looks like inside a working agency. One example was Get Stuff Done, a task agent that works tickets on a Kanban-style board. A Notion agent tags a task with "Claude" when it judges the work complex enough, and the managed agent picks it up from there.